# Code review: a script that rewrites a memory on Amazon Bedrock

This shell script replaces the text of a memory, a text document at a path inside a memory store, using the Managed Agents beta API.

```bash
curl https://bedrock.$AWS_REGION.amazonaws.com/anthropic/v1/memory_stores/$MEMORY_STORE_ID/memories/$MEMORY_ID \
    -H 'Content-Type: application/json' \
    -H 'anthropic-version: 2026-10-21' \
    -H 'anthropic-beta: managed-agents-2026-04-01' \
    --aws-sigv4 "aws:amz:$AWS_REGION:bedrock" \
    --user "$AWS_ACCESS_KEY_ID:$AWS_SECRET_ACCESS_KEY" \
    -H "x-amz-security-token: $AWS_SESSION_TOKEN" \
    -d '{"content": "Deploys run on Tuesdays."}'
```

**Endpoint: approved.** Update a Memory is a `POST` to `/anthropic/v1/memory_stores/{memory_store_id}/memories/{memory_id}` on the regional `bedrock` host. It handles content edits, renames through a new path, or both together.

**Headers and signing: approved.** The three request headers match Anthropic's example call, and so does the AWS SigV4 authentication through `--aws-sigv4`, `--user` and `x-amz-security-token`.

**Content: add a size check.** The optional `content` parameter (string or null) takes UTF-8 text of up to 100 kB, which is 102,400 bytes. This sentence fits, but generated text should be measured in bytes before it is sent. For a rename-only update, drop `content` and the text stays unchanged.

**Precondition: needs a decision.** The body has no `precondition`, so the update applies unconditionally. If the write should happen only when the memory meets a condition, send the optional `precondition` parameter, a `BetaManagedAgentsPrecondition`. The script must then handle HTTP status 409, which is how the request fails when the condition is not met.

**Response: currently ignored.** A 200 body contains `id`, `memory_store_id`, `memory_version_id`, `path`, `type` (`"memory"`), `created_at`, `updated_at`, `content_size_bytes`, `content_sha256` and `content`. Logging `memory_version_id` and `updated_at` would leave a record of each run.